A `max_tokens: 0` pre-warm derived from a real Claude API request writes the prompt cache early, provided that the copy is edited. For adaptive-thinking traffic, `thinking` and `effort` stay unchanged. `stream: true`, `output_config.format` and a `tool_choice` of `{"type":"tool"}` or `{"type":"any"}` come out, since each causes `invalid_request_error`. This Python helper assumes that the `cache_control` breakpoint sits on the system prompt or tools:

```python
import copy

warm = copy.deepcopy(real_request)  # dict of request parameters
warm["max_tokens"] = 0
warm["messages"] = [{"role": "user", "content": "warmup"}]
warm.pop("stream", None)
warm.get("output_config", {}).pop("format", None)
if warm.get("tool_choice", {}).get("type") in ("tool", "any"):
    del warm["tool_choice"]
client.messages.create(**warm)
```